# First step toward append-only: locate the change

Append-only is the long-term cure for the Claude API's "bound to a different conversation" 400 error on preserved-thinking models such as `claude-sonnet-5-6`: code stops altering content that precedes a thinking block. The work begins by identifying the change that fails the prefix check, and the error text can name it. To see where your code makes that change, update Claude Code and then run a command in it from your code's repository:

```text
claude update
```

```text
/claude-api preserved-thinking-migration
```

Looking by hand is also an option.